**Decision record: streaming style for a Claude event forwarder (Anthropic Python SDK)**

*Context.* We run many small worker processes. Each one calls Claude Opus 5.6 through the Claude API and passes every streaming event, unchanged, to a downstream queue. Streaming here means that the response arrives as a sequence of events and not as one finished message. The workers have tight memory limits, and no worker ever needs the assembled reply.

*Options.* The Python SDK offers two ways to stream.

1. `client.messages.stream()`, the helper that Anthropic recommends. It accumulates state as the response comes in, and the stream object it returns exposes `text_stream` (the text, piece by piece) and `get_final_message()` (the accumulated message).
2. `client.messages.create(..., stream=True)`, the low-level form. It hands back the raw event iterator and nothing more, and it uses less memory.

*Decision.* The forwarder uses option 2. Its starting skeleton, with `client` as the SDK client, prints the type of each raw event where the queue write will later go:

```python
for event in client.messages.create(
    model="claude-opus-5-6",
    max_tokens=64000,
    messages=[{"role": "user", "content": "Write a story"}],
    stream=True,
):
    print(event.type)
```

*Consequences.* The SDK performs no final-message accumulation in this form, so a worker has no `get_final_message()` to call when the loop ends and no `text_stream` to iterate. A consumer that wants the complete reply has to build it from the events.

*Scope.* The choice applies to the forwarder alone. Both conditions for the low-level form hold there: raw events are all that the code needs, and memory use matters. Every other service that streams from Claude starts from `client.messages.stream()`, and the forwarder would move to it as well if it ever had to store or inspect finished messages.